**No environment created yet, but the session command wants one**

*I brought up self-hosted Claude Managed Agents with Docker Compose and never made an environment. `ant beta:sessions create` takes `--environment-id`. Where would I get that value?*

The Compose stack has its own environment, and it names it `compose-sandbox`. The flag takes the environment's ID, so look the ID up by that name. In the terminal where `ant` points at your server, run:

```bash
ENVIRONMENT_ID=$(ant beta:environments list --format raw \
  --transform 'data.#(name=="compose-sandbox").id' --raw-output)
```

The `--transform` expression selects the entry whose `name` is `compose-sandbox` and returns its `id`. Pass the result as `--environment-id "$ENVIRONMENT_ID"` when you create the session. The name belongs to the Docker Compose stack, which is meant for development and not for production.